One question sorts a tool that should be deferred: did the application know about it when the Claude API conversation started? If so, list it in `tools`, mark it deferred there, and show it later by reference. If it turns up only afterwards, define it by value in a `tool_addition` block and put the mark inside that block's `definition`. The mark is `defer_loading: true` in both cases, and defining by value requires the `inline-tools-2026-09-15` beta. Leave at least one tool in `tools` non-deferred.